**Managed Device Certification**

"Managed Device Certification" is the fourth scenario in the `probe-sdk` skill of the Zoom plugin, a partner-built Claude plugin in Anthropic's knowledge-work-plugins repository on GitHub. Automated checks using the Zoom Probe SDK run across an approved matrix of browsers and devices. Two results are persisted: the pass/fail score and the feature support profile. The certification output is then used to guide endpoint policy and rollout.